**Why a session may run in any commercial AWS Region**

A new session in Claude Desktop on 3P, the third-party inference deployment, can begin on an Amazon Bedrock inference profile whose requests AWS may process in any commercial AWS Region. Those are the profiles with the `global.` prefix. This can happen when the administrator has supplied no model list, which bearer token and credential helper setups allow, leaving the picker free to offer all Claude inference profiles that the account lists. The list that is missing in this case is the key `inferenceModels`.